While writing instructions for an internal agent, a platform engineer called Wen needs one paragraph explaining when the agent should reach for the company's monitoring data and when it should leave it alone. The company monitors with Checkly.

The Claude marketplace listing for Checkly MCP, Checkly's official MCP server, gives wording she can adapt: "Use it when your agent needs live Checkly account context, check status, check results, test sessions, root cause analyses, result assets, status pages, incidents, account environment variables, or to trigger existing checks."

Two details in that sentence matter for her paragraph. The account context is described as live, and the triggering applies to existing checks. Wen therefore writes that the agent should use Checkly MCP for any of the listed kinds of information, or to trigger a check that already exists.